Felix builds the web front end for a travel-booking agent. A connected tool server sometimes asks for input, and he wants his code to see who is asking, the wording of the request, and whether it involves a form or a link.

The back end uses the TypeScript Claude Agent SDK, so the `Elicitation` hook is the callback to write. Its input names the MCP (Model Context Protocol) server in `mcp_server_name` and gives the text in `message`. Those two strings are required.

```typescript
type ElicitationHookInput = BaseHookInput & {
  hook_event_name: "Elicitation";
  mcp_server_name: string;
  message: string;
  mode?: "form" | "url";
  url?: string;
  elicitation_id?: string;
  requested_schema?: Record<string, unknown>;
};
```

Everything else may be absent. `mode` is `"form"` or `"url"` when set, and Felix tests `url`, `elicitation_id` and `requested_schema` for `undefined` before using them.